**The Tunnels page in claude.ai now only lets me archive and revoke. Is the UI broken?**

That behavior is expected when your Claude Enterprise organization has lost the use of MCP tunnels: the **Tunnels** page then allows an Owner only archiving and revoking. A different state is easy to confuse with it. If one tunnel's page has no **Connect tokens** section, that tunnel comes from the research preview, and the fix is to follow the upgrade from research preview. A **Beta** badge or **Beta token** on the page marks a research preview tunnel too. Remember that archiving a tunnel is permanent.